Version 2.1.340 is the minimum named for two features listed under Claude Code 2.1.345. One is the Fast mode switch that Remote Control added to the model menu at claude.ai/code, which appears only in sessions where fast mode is available. The other concerns keeping a chosen size across most later cloud sessions on the same model: Claude Code on the web saves the value set with `/autocompact`, and the v2.1.340 requirement applies when working in a terminal or VS Code.